Python's standard `logging` module is the channel through which the Anthropic Python SDK reports its logs, and an environment variable is what turns them on. Someone troubleshooting Claude API calls from a script can set that variable to `debug`, or to `info`, in the environment where the script runs. The variable is named `ANTHROPIC_LOG`, so the full settings read `ANTHROPIC_LOG=info` and `ANTHROPIC_LOG=debug`.